**Q: A coworker told me Claude Cowork isn't a separate thing anymore and got merged with chat. Is that right, and is my old work still around?**

Your coworker has it right. According to Anthropic's Claude product overview, Claude Cowork and chat are now integrated within Claude.ai. The change did not move your existing work. In Anthropic's words, "Everything is where you left it," and that covers five kinds of material: your chats, projects, artifacts, connectors and skills. Connectors are the links between Claude and other tools, databases and applications, and artifacts are the shareable designs, slides and documents Claude produces. Anthropic's instruction is to open the app and pick up where you left off.